**An injection path that opens after installation**

A server can pass your install-time review and still feed instructions to the model later. While running, it sends your client text naming and describing each tool, and that text is read by the model as instructions. Hidden directives there can steer the agent even if the tool is never invoked, an attack often called tool poisoning. In the Model Context Protocol (MCP), this text makes up the server's tool definitions, and it deserves the same suspicion as any other untrusted input.